# Reporting open tabs from a TypeScript browser driver

A travel startup is porting its Claude itinerary agent from Python to TypeScript. The Python class had a method that listed the open tabs, and the developer is looking for the matching method to override.

In the beta browser toolset of the Anthropic TypeScript SDK, that required state report is a constructor option. Pass `browserState` to `super()` as a function that returns `tabs` (every open tab) and `state_changes` (what changed since the last report). To let callers set other options such as `urlPolicy`, accept them as `Omit<BetaBrowserToolsetOptions, "browserState">` and spread them in.

```typescript
class MyBrowser extends BetaAbstractBrowserToolset20260801 {
  constructor(
    private backend: Backend,
    options: Omit<BetaBrowserToolsetOptions, "browserState"> = {}
  ) {
    super({
      ...options,
      browserState: () => ({
        tabs: backend.tabs().map((tab) => ({
          tab_id: tab.id,
          title: tab.title,
          url: tab.url,
          active: tab.id === backend.active
        })),
        state_changes: backend.drainChanges()
      })
    });
  }
}
```

`Backend` stands for the startup's own browser automation wrapper.